Self-termination is built into the model×effort walk of an eval-driven Claude cost-reduction search. The walk tests cells, each a pairing of a Claude model with an effort level, against the incumbent configuration. It ends when two conditions hold together: no unprobed cell has a projected cost below the incumbent's, and the walk's extension trigger is quiet. At that point the incumbent is the answer.